**Q: New to customer success here. What was OpusClip's "account-health watcher" meant to do, and what would it look at?**

It was a planned agent for CSMs, or customer success managers, at OpusClip, the AI video clipping company whose B2B revenue team builds its tools with Claude Code. The watcher would monitor three kinds of data continuously: usage data, support data and CRM data. From those signals it would surface either churn risk, meaning a customer may leave, or an expansion opportunity, and it would do so before either side had asked. OpusClip listed it as one of three proactive use cases the team was actively building toward, together with an agent that triages campaign replies and a pre-call research agent.